`idleCompaction` is the setting in `settings.json` that controls idle compaction, the feature that summarizes conversations of 200K tokens or more once they have been idle for about an hour. The feature runs in the VS Code extension and in Claude Desktop's Code tab. According to the Claude changelog, setting `idleCompaction` to `false` turns it off.